Tomasz is a site reliability engineer who keeps his company's configuration in code. One item is still outside his scripts: the setting for where the company's Anthropic organization sends its telemetry. He wants to define it, read it back and change it from Python.

The Anthropic Python SDK handles this with the beta resource `client.beta.organization.telemetry_destinations`. Three of its methods each return a `BetaTelemetryDestination`. `create(**params)` sends POST /v1/organizations/telemetry_destinations. `retrieve(destination_id)` sends GET /v1/organizations/telemetry_destinations/{destination_id} and takes only the ID. `update(destination_id, **params)` sends POST to /v1/organizations/telemetry_destinations/{destination_id}.

```python
destinations = client.beta.organization.telemetry_destinations
created = destinations.create(**params)
current = destinations.retrieve(destination_id)
changed = destinations.update(destination_id, **new_params)
```

`client` is his SDK client, and `params` and `new_params` are dictionaries of request parameters that he fills in.